OpenAPI's `nullable` is an example of a keyword that JSON Schema itself doesn't define. In a structured outputs schema, Claude Mythos Preview and Claude models numbered 5.5 or lower accept most keywords of this kind, though not necessarily all. Depending on that tolerance is unwise: models later than Claude 5.5 return an error for such keywords, so a schema containing `nullable` that passes on Claude Fable 5.2 fails on a later model.